After moving from Claude Haiku 4.5 to Claude Haiku 5.5, a news-summary widget sometimes shows an empty box. Its code displays whatever comes first in the response. The developer also notices that token counts for the same articles have gone up.

Both symptoms match known changes in Claude Haiku 5.5 (`claude-haiku-5-5`). Adaptive thinking is on by default, so a response can begin with `thinking` blocks ahead of the answer. The text of those blocks is omitted unless `thinking.display` is set to `"summarized"`. The widget should skip `thinking` blocks when it looks for the answer, and set `thinking.display` to `"summarized"` only if it wants that text.

The higher counts come from the tokenizer, which divides text into tokens. Claude Haiku 5.5 uses one that produces more tokens for the same text, so estimates measured on Claude Haiku 4.5 need remeasuring.